You never set a timeout on your MCP client, yet a hung call to a wrapped MCP server failed after around a minute. On a TypeScript self-hosted worker in the Claude Managed Agents beta, that is the expected timing, and it did not come from the worker's tool call limit, which is the fallback that Python and Go workers rely on. The error tool result was produced by TypeScript's backstop, its last-resort limit for such calls: the default request timeout of the MCP SDK.